**Briefing for workspace owners and admins: write access in Toffu**

*What the plugin is.* Toffu appears on the Claude marketplace as a plugin that can be added to Claude. The listing calls it an "AI marketing teammate" and describes its job as pulling analytics and running ad campaigns across Google, Meta, LinkedIn and more.

*What it reaches.* Through Toffu, Claude connects to a company's marketing stack. That means ad accounts on Google Ads, Meta Ads, LinkedIn Ads and other platforms, together with analytics, content channels and marketing memory.

*The decision that belongs to owners and admins.* Toffu starts with every write switched off. Writes stay off until a workspace owner or an admin turns on the setting called MCP write access, and that is done in Toffu.

*What still applies once writes are on.* In Toffu, an apply is the call that runs a previously stored and previewed change against an ad account, made with `apply_change` or `apply_write`. Server-side budget limits apply to every such call.

*How long a change can be reversed.* An applied change can be reverted with the `undo_change` tool. The window for doing so is 24 hours, so a team that wants to use `undo_change` on a change it has applied needs to act inside that period.